**I write protocols for a living, so I'm curious what feeds the content. When the clinical-trial-protocol skill drafts Sections 1-6, what is it drawing on?**

Step 2 (Clinical Protocol Foundation) of the clinical-trial-protocol skill in Anthropic's anthropics/healthcare repository names two data inputs and one source of guidance. The first input is the intervention metadata: the intervention type, name, indication and initial context. The second is the clinical research summary produced in Step 1, which covers similar trials, FDA guidance, disease background and a recommended design. Guidance on structure and regulatory requirements comes from the selected protocol template. Claude is told to follow the template's structure while adapting Sections 1-6 for the specific intervention and indication.